**PM here. What's in the product-management plugin from knowledge-work-plugins, and which tools does it hook into?**

The product-management plugin in Anthropic's anthropics/knowledge-work-plugins repository writes specs, plans roadmaps, synthesizes user research, keeps stakeholders updated and tracks the competitive landscape. One of its slash commands, the explicit actions you trigger yourself, is `/product-management:write-spec`. Its connectors, which link Claude to external tools via MCP servers, number twelve: Slack, Linear, Asana, Monday, ClickUp, Jira, Notion, Figma, Amplitude, Pendo, Intercom and Fireflies. It's built for Claude Cowork and compatible with Claude Code.